Per-message `effort`, the beta feature (`mid-conversation-output-config-2026-07-01`) that sets effort in a system message's `output_config`, supports ten models: Claude Fable 5.2, Mythos 5.2, Fable 5.1, Mythos 5.1, Opus 5, Opus 5.6, Sonnet 5.6, Opus 5.5, Sonnet 5.5 and Haiku 5.5. Two of them accept it only with thinking on. Claude Sonnet 5.5 returns a 400 when it is combined with `between_tools`, and Claude Haiku 5.5 returns a 400 when it is combined with `disabled`. Some platforms support only part of the list.